**Can I add instructions while returning tool results?**

*Claude called web fetch plus my shell tool in the same turn. While sending the shell output back, I'd love to tack on "also keep it short." Is that OK?*

Not in that message. On the Claude API, when a turn mixes a server tool that Anthropic runs with a client tool that you run, the user message that continues it may hold only `tool_result` blocks, one per client `tool_use` block:

```json
{
  "role": "user",
  "content": [
    {
      "type": "tool_result",
      "tool_use_id": "toolu_01PjgRJLbXrXEMZwDNYLnBqk",
      "content": "Linux demo-host 6.8.0-52-generic x86_64 GNU/Linux"
    }
  ]
}
```

Wait until the turn completes, then send "also keep it short" as its own user message.